**When Tunnel OAuth configuration gets set**

**Tunnel OAuth configuration** is an option that appears when an Owner adds a custom connector in claude.ai for an MCP server behind a Claude Enterprise MCP tunnel. The standard steps leave it off. You set it, in place of those steps, when the OAuth authorization server is inside your network or its source-IP allowlist blocks Anthropic, and two further things are true: the authorization server has a route on the tunnel, and there is no split metadata.